**Whole-request timeouts in a Resumable Messages client**

A whole-request timeout is a client setting that limits how long one call may last from start to finish. For Resumable Messages, the Claude API beta that pauses and continues long turns, this setting must be no lower than the server timeout, one of the points at which the API can pause a turn and return a resumption token. Setting it equal to or above that value keeps the client waiting until the response comes. The rule holds for manual resuming and for SDK automatic resuming alike.